# The five corpus tiers of the knowledge-wiki quickstart, compared

Anthropic's knowledge-wiki quickstart (`managed-agents/knowledge-wiki` in anthropics/claude-quickstarts) builds a wiki from filings, with M&A due diligence as its worked example. A tier is a named selection of those filings, and each of the five has its own manifest.

| Tier | Documents | Character | Cost recorded? | Rewritten by `build_manifest.py`? |
|---|---|---|---|---|
| `core` (default) | 8 | annual reports, proxies, a 10-Q and the deal's 8-Ks; 2.8 MB of text | yes | never |
| `quickstart` | 8 | short deal-window filings, for a first look at the mechanics | no | yes |
| `mini` | 26 | the smaller deal-window filings; more documents than core, less text | no | yes |
| `standard` | 37 | the larger room | no | yes |
| `full` | 42 | every deal-window filing, without core's FY2022 annual report | no | yes |

Document count is a poor guide to size here: `mini` has over three times as many files as `core` and still holds less text. Nor does `full` contain `core`, since it omits the FY2022 annual report.

The demo questions and the measured comparison are written for `core`, and it is the one tier with a recorded run: 23 minutes and about $16 at list price. That run used Claude Haiku 5.5 for the agents that read and Claude Sonnet 5.5 for the lead agent and the raw-documents baseline, with thinking at the platform's default. Another user's run will vary with model choice and with API pricing at the time.

All five manifests ship in the folder, so a fetch needs no preparation. Refreshing them from EDGAR with `build_manifest.py` is optional, and it belongs before `fetch_data_room.py`, not after.